Frequent 429 or 529 errors before Claude runs can puzzle a team whose Claude structured outputs traffic uses just one JSON output schema. Schema variety is not the only factor behind these compilation errors. Sending more slowly is the advice when a request falls into a higher-risk group: it belongs to a workspace with a customer-managed encryption key, comes from an organization with HIPAA readiness enabled, or runs on Claude Models on Google Cloud (Google managed) or Amazon Bedrock. Certain rules differ for Claude 5.5 and earlier models.